**Where to run a French-speaking Managed Agent**

*Building on Claude Managed Agents, users write in French. Which platforms, which models?*

Three platforms list multilingual support as Available through Managed Agents: the Claude API, Claude Platform on AWS, and Claude Models on Google Cloud (Anthropic managed). On all three the listing covers all models, and the support is always on, so French needs no activation step.

Check the exact platform name, since AWS and Google Cloud each have more than one Claude offering. Amazon Bedrock, Amazon Bedrock (bedrock-runtime) and Claude Models on Google Cloud (Google managed) list multilingual support for the Messages API only. Microsoft Foundry also lists just the Messages API.